**Payment details visible to Claude Duet through Link**

Link, Stripe's digital wallet, exposes a limited set of details to Claude Duet once it is connected. For saved payment methods, Claude Duet can see the card type, the last four digits of the card or bank account, the nickname and the expiration date. It can also see the user's shipping addresses. Claude isn't given the full credit card number (PAN) or the full bank account number. Claude Duet is a research preview for Pro and Max plans in the US.